# Per-session model overrides in Claude Managed Agents

A stored agent in Claude Managed Agents carries a configured model. The road trip planner quickstart in anthropics/claude-quickstarts defines two such agents. "Road trip planner", in `agents/roadtrip-planner.md`, runs `claude-sonnet-5` and declares `multiagent:` with `type: coordinator`, listing `./plan-reviewer.md` under `agents`. "Plan reviewer" runs `claude-opus-5`. When `ant apply` processes the files, it creates the reviewer first and converts the roster path into `{type: agent, id, version}`.

Trying the planner on another model does not require editing that file. A session can be created with the `agent_with_overrides` selector, which names the stored agent and supplies replacement settings:

```ts
client.beta.sessions.create({
  agent: { type: "agent_with_overrides", id: agentId, model: "claude-opus-5" },
  // ...
});
```

The replacement holds for that one session. The stored agent is neither copied nor given a new version, and the same mechanism covers `system`, `tools`, `mcp_servers` and `skills`. In the quickstart, picking a model in the header starts a new trip with this `model` override.

Because the choice originates in the browser, the quickstart validates it. The requested `model` is checked against the picker's list in `src/lib/models.ts` before it reaches `sessions.create`, which stops a caller from running the agent on a model the app never offered.

Display follows the API rather than the request. The header reads `session.agent.model`, taken from the session's resolved `agent` snapshot, so the name on screen is what the API resolved and not what the client asked for. Since the stored agent never changed, pressing "New trip" brings back its configured model.